**Session picker at launch: permission mode in Claude Code**

The session picker opens at launch with `claude --resume` alone, with `claude --from-pr`, or with a name that matches more than one session. A session you select there starts in the permission mode that a new session would get from the same command line. Plan mode is the exception: a session that ended in it resumes in plan mode, and no other stored mode is restored.

Passing `--permission-mode`, `--dangerously-skip-permissions` or `--fork-session` prevents the plan mode restore. A deny rule that removes the `ExitPlanMode` tool or the `permissions.denyInsteadOfPrompting` setting can also block it.